During code review of a fantasy-football advice bot, a teammate notices reasoning showing up midway through a loop of stats lookups on Claude Sonnet 5.6. Curious, she asks the developer what this behavior is and what its data handling status is, so that the project's README describes it accurately.

The behavior is interleaved thinking: thinking between tool calls, on by default on the Messages API as part of adaptive thinking. Its status for zero data retention (ZDR) is Eligible, and the endpoint to which that applies is `/v1/messages`. The status carries one qualification: restrictions apply to Covered Models.

An accurate README line therefore has three parts. It says that interleaved thinking is eligible for ZDR, it names `/v1/messages` as the applicable endpoint, and it keeps the Covered Models restriction instead of writing an unqualified yes.